Before offering Enterprise Frontier Safeguards (EFS) on Claude Platform, a developer of a project-management tool tries to plan the rollout in a spreadsheet. Two columns stay empty: which customer accounts can be included, and how many user profiles to set up.

Both columns depend on a step that comes first, which is classifying the offering. An offering is promptable when end customers, meaning the tool's own customers, can instruct Claude in their own words and get back whatever they ask for. It is non-promptable when the product reliably limits the instructions, the output, or both.

That classification sets which end customers the offering can serve and how many user profiles it needs. The developer therefore classifies each offering in the tool, then reads the EFS requirements for promptable and non-promptable offerings to fill in the plan.